**Q: I pressed `Esc` to back out of a `Ctrl+R` search in Claude Code, and it left the matched prompt in my input. Isn't `Esc` supposed to cancel?**

Not in the classic renderer's inline history search. There, `Esc` behaves like `Tab`: it accepts the current match and lets you keep editing it. The keys work like this:

- `Tab` or `Esc` accepts the match for editing.
- `Enter` accepts the match and executes it at once.
- `Ctrl+C` cancels and puts your original input back.
- `Backspace` cancels when the search text is empty.

Avoid `Enter` if you want to adjust the prompt first. The search dialog in fullscreen rendering is different: `Esc` cancels it, and `Enter` only places the match in the prompt input.